A team whose eval harness writes results in its own folder layout can still get a hillclimb `report.html` on Claude Platform. The work is divided in two. Reading the folder, whatever it looks like, falls to an adapter, and building the HTML falls to a renderer. Exactly one file passes from the first to the second. That file follows version 2 of the hillclimb state schema and is named `state.json`.